After every community workshop, Rosa downloads the finished video and transcript from Zoom by hand and files them in her nonprofit's archive. A volunteer developer offers to automate it and asks which approach fits, since nothing needs processing during the call.

For Zoom-hosted MP4, M4A or transcript assets retrieved after a meeting ends, the Zoom plugin's Meeting SDK Bot (Linux) guide says to use the cloud-recording path. It has three parts: the meeting or account cloud recording settings, the `recording.completed` webhook, and the recordings download API. The skills involved are `zoom-rest-api` and `zoom-webhooks`, and the guide orders their work like this:

```text
Optional post-meeting cloud path
  -> zoom-webhooks recording.completed
  -> zoom-rest-api recordings download
```

The guide reserves its other mode, raw recording, for bots that must process or persist media themselves. Rosa only needs Zoom-managed files afterward, so the cloud path is hers.